# How to Review a Zoom Cobrowse Token Design

These steps check a Zoom Cobrowse integration against the JWT authentication guide in the `cobrowse-sdk` skill of the partner-built Zoom plugin for Claude, which is kept in Anthropic's knowledge-work-plugins repository on GitHub. A JWT is a JSON Web Token, and the guide sets out how such tokens should be issued for Cobrowse.

1. **Count the tokens by role.** The guide calls for different JWTs for the customer role and the agent role. A design in which the customer and the agent share a single token departs from it, and the correction is to generate one token for each role.

2. **Find the code that generates them.** According to the guide, Cobrowse JWTs are generated server-side with the SDK key and the SDK secret. If generation happens on the client, move it to the server.

3. **Trace the SDK secret.** Search everything delivered to the client for the secret, because the guide says that it must never be exposed client-side.

4. **Check the lifetime.** Short-lived tokens are what the guide recommends for Cobrowse. It names no exact duration, so this step confirms that both the customer token and the agent token are issued with a short life.

Suppose a team's web page contains the SDK secret and builds one long-lasting JWT that customers and agents both use. That design fails all four checks. Bringing it into line means taking the secret out of the page, generating tokens on the server from the SDK key and SDK secret, shortening their lifetime, and issuing separate customer and agent tokens.